The secretary of a housing cooperative saves the automatic text of board meetings held on Zoom, using a Windows tool that a member wrote. The saved file is hard to read: half-finished versions of the same sentence appear over and over before the finished one.

Live transcription in the Windows Zoom Meeting SDK streams partial results while someone is still talking. The captions guide in the Zoom plugin (anthropics/knowledge-work-plugins) marks this as important: only messages of type `SDK_LiveTranscription_OperationType_Complete`, which signals a complete sentence, should be processed as final transcription text. The other operation types, such as `Add` and `Update`, represent partial or streaming results.

The fix for the member who wrote the tool is a filter in the handler that receives transcription messages. Following the guide's rule of filtering by `GetMessageOperationType() == Complete`, the tool writes a line only when the type is `SDK_LiveTranscription_OperationType_Complete` and skips the rest.